An agent at a logistics firm is reacting to a flood of bad shipment updates, and the developer on duty, Ines, needs the updates to stop reaching it right now.

SEP-3415, the Model Context Protocol (MCP) Events extension proposal created 2026-10-05, gives the client a kill switch for each delivery mode. For the two modes in which the client makes the request that carries the events, the steps are these:

- **Poll** (`events/poll`, request/response): the client stops polling.
- **Push** (`events/stream`, a long-lived request that delivers events as notifications): on HTTP the client aborts the request stream, and on stdio it sends `notifications/cancelled`.

Ines first checks which mode and transport her client uses. Her agent holds a push stream over HTTP, so she aborts that request. Webhook subscriptions are stopped differently, through `events/unsubscribe` or expiry.